**`onSessionJoin`, `onSessionLeave`, `onUserLeave` and `onError`**

`onSessionJoin` is the `IZoomVideoSDKDelegate` callback in the Zoom Video SDK for Windows where an app starts audio/video and subscribes to self. `onSessionLeave` is where it cleans up resources; the method has two overloads, one without a reason and one with. `onUserLeave` is where it cleans up user resources, and `onError` is where it handles errors.

```cpp
void onSessionJoin() override {}
void onSessionLeave() override {}
void onSessionLeave(ZoomVideoSDKSessionLeaveReason reason) override {}
void onUserLeave(IZoomVideoSDKUserHelper* helper,
                 IVideoSDKVector<IZoomVideoSDKUser*>* userList) override {}
void onError(ZoomVideoSDKErrors errorCode, int detailErrorCode) override {}
```